Every Monday, a finance manager named Dieter opens a Slack thread and retypes the same explanation for Claude: the reports are in an S3 bucket, the region is Oregon's `us-west-2`, and no, nobody needs to supply keys. His admin already connected an IAM role, so he wonders why he keeps explaining it.

A Claude Tag AWS role connection gives Claude access in the channels where the role's access bundle applies, but Claude also needs to know what the role is for. The place for that is the custom instructions of the scope. A line like this does it:

```text
Use the AWS CLI to read the S3 bucket example-reports in us-west-2. AWS access is already set up.
```

The line names the tool, the bucket and the region, and it tells Claude that access exists. Dieter's team substitutes its own bucket and region.